Last month a litigation paralegal sent five salespeople a notice telling them to keep their documents for a dispute. He now wants that on the case record, along with a date for revisiting it. The legal hold step of the `/matter-intake` skill, in the litigation-legal plugin of anthropics/claude-for-legal, captures both.

It first asks whether a hold was issued. If so, it records the date, the scope and the custodians as a list of names, here the five salespeople. It then sets a next refresh date, which defaults to six months from issuance and is adjusted per matter. A hold issued on 2026-02-15, for example, gets a default refresh of 2026-08-15. The step also asks for the hold notice itself, if one was issued.